During a planning call, a patient advocate raises three points. What happens when someone's health problem has not cleared up? How will the team know people took the treatment? Will participants see their own scan results?

Section 8.2, Safety and Other Assessments, of the clinical trial protocol template in the anthropics/healthcare clinical-trial-protocol skill prompts the writer on each. Under assessment of adverse events, the protocol describes provisions for follow-up of ongoing adverse events and serious adverse events (AEs/SAEs). Assessment of study intervention adherence can be described there, or the text may instead refer to Section 6.4, Study Intervention Compliance. On the third point, the template asks for a discussion of the results of any study-specific procedures that will be provided to participants, such as radiographic or other imaging or laboratory evaluations.